**Setting `worktree.location`: file, format, and overrides**

`worktree.location`, the worktree folder for Claude Desktop SSH sessions (v1.44121.0 or later), goes in `~/.claude/settings.json` on the remote machine. Its value is a string holding either an absolute path or a path that starts with `~/`.

```json
{
  "worktree": {
    "location": "~/worktrees"
  }
}
```

Two things can override it. A **Worktree folder** set on the SSH connection in Desktop takes precedence. And if your organization restricts which folders sessions may use, Desktop keeps worktrees inside the project.